**Empty admin and user screens, then a pre-filled policy**

*I've written my key policy for Claude Platform on AWS. The KMS wizard wants administrators and users, then shows a policy of its own. Do I merge mine into it?*

Replace it. When you create a key for customer-managed encryption keys (CMEK) through **Customer managed keys > Create key**, select no key administrators, select no key users, and add nothing under **Other AWS accounts**. Your custom policy already does that work: one statement gives your AWS account full admin control, and the others grant the service principal `aws-external-anthropic.amazonaws.com` the access it needs. At the **Edit key policy** step, click **Edit**, overwrite the whole policy with your own, click **Next**, and then click **Finish** on the review step.